Olu moderates a busy sales channel where Claude sometimes answers messages nobody addressed to it. He tried to silence it everywhere by posting `@Claude !mute` at the channel's top level, and Claude posted this:

```text
:mute: Muting works per thread — reply `@Claude !mute` (or `!unmute`) inside the thread you mean.
```

Claude Tag has no channel-level mute. The `!mute` command stops Claude's replies only in the thread where it is run, and at the top level it produces just that hint.

What Olu needs is a channel setting. To quiet unprompted replies across the whole channel, he sets the channel's **How Claude participates** setting to **Only when @-mentioned**. He can still use `@Claude !mute` inside any single thread where Claude should stop replying.